A drug safety specialist at a biotech firm is building a checklist of side-effect topics that a draft trial document will list. Her team drafts with the clinical-trial-protocol skill, a Claude Code skill in Anthropic's anthropics/healthcare repository, so she can copy her checklist from its fixed table of contents. Section 8.3, Adverse Events and Serious Adverse Events, has nine subsections:

```
8.3.1 Definition of Adverse Events (AE)
8.3.2 Definition of Serious Adverse Events (SAE)
8.3.3 Classification of an Adverse Event
8.3.4 Time Period and Frequency for Event Assessment and Follow-Up
8.3.5 Adverse Event Reporting
8.3.6 Serious Adverse Event Reporting
8.3.7 Reporting Events to Participants
8.3.8 Events of Special Interest
8.3.9 Reporting of Pregnancy
```

Adverse events (AE) and serious adverse events (SAE) each get a separate definition and a separate reporting heading. Pregnancy reporting and events of special interest also have their own entries. Step 2 of the skill instructs Claude to reproduce this table of contents exactly.